# Theme examples: a backdrop plugin for Claude Code's desktop window

Theme examples is a plugin in Anthropic's `claude-plugins-official` repository on GitHub. It lives under `plugins/theme-examples` and is released under the Apache License 2.0. The plugin supplies twenty animated scenes, called themes, that are painted behind the Claude Code desktop window. A user chooses a scene for a whole project or for one session. The set includes a lagoon seen from above, a night reef, a koi pond, halftone sunrises, pen-plotter tides, paper gardens, a departure board and a starfield in braille dots.

The plugin also serves as a teaching sample. It demonstrates what a plugin can do with the backdrop of the desktop window, and its README invites people to "read it, copy it, change it." Anyone who installed an earlier copy named `desktop-themes` has to turn that copy off first, since the two ask for the same two command names. Themes picked in the earlier copy do not carry over.

Every scene is drawn for either a light or a dark window. Eight of the twenty exist in both kinds, and each of those names its twin. The app, not the plugin, decides whether the window follows a theme's kind, and this depends on the app's version. Where the window keeps the user's own setting, the user either selects a theme made for it or changes the setting under Settings, General, Appearance.

Drawing a scene requires a version of Claude Desktop that draws a mod's backdrop behind the chat. When no window has said that it draws one, all commands still answer. Applying a theme, previewing one or typing `/fireworks` then adds a note that this window may not draw themes yet, and a theme applied to the project is still saved.